**Beta status of the Outcomes events**

`user.define_outcome` and the `span.outcome_evaluation_*` events, which serve the Outcomes feature, are part of the Claude Managed Agents beta. The Claude Cookbook Outcomes guide (May 3, 2026) used the Python SDK, stored the beta identifier in a list, and passed that list as `betas=BETAS` to `client.beta.agents.create` and `client.beta.sessions.create`. In the session call below, `writer` is the created agent and `env` the created environment.

```python
BETAS = ["managed-agents-2026-04-01"]

session = client.beta.sessions.create(
    agent={"type": "agent", "id": writer.id, "version": writer.version},
    environment_id=env.id,
    title="Brief: EV fast-charging unit economics",
    betas=BETAS,
)
```